Two colleagues at a trading desk want opposite things. One has a January ledger in TRES Finance with a few unpriced transfers and wants only the gaps filled. The other knows that every January price for his token is wrong and wants them all replaced. Both jobs use the `bulkFiatEdit` mutation, which sets a fiat unit price for an asset across a date range, and one optional flag decides the outcome. According to the tres-cost-basis skill in the TRES Finance plugin for Claude Code, `updateExistingFiat: false` is the default and only fills in missing fiat values. With `updateExistingFiat: true`, all fiat values in the range are overwritten. The skill tells Claude to confirm the parameters first. The second colleague's variables would look like this:

```json
{
  "assetClassId": 42,
  "currency": "USD",
  "startDate": "2024-01-01",
  "endDate": "2024-01-31",
  "unitPrice": 1.0,
  "updateExistingFiat": true
}
```